Code that consumes a streamed Claude text reply on Amazon Bedrock can rely on a fixed sequence instead of handling events in arbitrary order. The text itself arrives in the middle, spread across many `contentBlockDelta` events. One `messageStart` event precedes them, and three events close the stream in turn: `contentBlockStop`, `messageStop` and finally `metadata`. This is the ordering that the `converse_stream` function always produces for text responses.